A bootstrap endpoint is a source of LLM gateway configuration for the Claude Office add-ins (Excel, PowerPoint, Word, Outlook). When the configuration comes from one, the add-in keeps the gateway token current with no user action. The bootstrap response declares an expiry. About five minutes before that time, the add-in calls the endpoint again and applies the returned token to the session that is already running.